The Configuration Interaction Audit in the Claude Security plugin for Claude Code instructs Claude never to enumerate option tuples, because the combination space over N options is exponential. Candidate combinations come from the code instead: from guard conditions at security enforcement points (the locations where a check actually executes) and from places where option values meet. The analysis thereby becomes linear in enforcement points and code connections rather than exponential in the option count.